A `wag` credential is the vault credential that lets an agent in self-hosted Claude Managed Agents reach an MCP server through a workload authorization grant (beta). Before rolling back an upgrade, save the API's record of every active one. Make those requests as a caller that can read every vault, such as an `admin`. The complete rollback procedure is in the documentation inside the archive of the release you're leaving.